**"No browsers are connected"**

"No browsers are connected" is a Claude Code error with two possible causes. Either Chrome isn't open with the Claude in Chrome extension signed in to the same claude.ai account and organization as Claude Code, or Claude Code can't reach `bridge.claudeusercontent.com`. First confirm that Chrome is open and that the extension's account and organization match Claude Code's. If they do, check that the network lets Claude Code reach `bridge.claudeusercontent.com`.